`read:plugins` and `write:plugins` are the scopes that an Enterprise Admin API key carries in order to call the Plugins API in a Claude Enterprise organization. The `read:plugins` scope is accepted by `GET` endpoints, while `write:plugins` is accepted by `POST` and `DELETE` endpoints. A key can hold either scope or both together. Apart from these, two other scopes also permit reads.